**What must be in place before personal Claude data moves to Enterprise**

Moving data from a claimed personal Claude account into an employer's Claude Enterprise workspace depends on a step by the admin. After the organization claims its email domain, its admin has to add the user and give that user a seat, and only then can the data be brought over. The choice that performs this permanent move is called "Bring what you can." Organizations with HIPAA readiness or customer-managed encryption keys (CMEK) turned on don't have that choice.